A technical writer keeps a folder of product manuals and wants her MCP server to hand out any one of them by file name. She would rather not write a separate function for each manual.

The Python guide in Anthropic's mcp-builder skill, part of the anthropics/skills repository, handles this with a resource. FastMCP, the high-level server framework in the official MCP Python SDK, exposes data through the `@mcp.resource` decorator and a URI template, which is an address with a placeholder in braces. The placeholder `{name}` becomes the function's `name` parameter:

```python
@mcp.resource("file://documents/{name}")
async def get_document(name: str) -> str:
    document_path = f"./docs/{name}"
    with open(document_path, "r") as f:
        return f.read()
```

One function then covers every file in `./docs/`. The guide describes this as efficient, template-based access, and says it is useful for static or semi-static data that needs no complex parameters.